Claude Managed Agents applies its own thinking settings for each model when no thinking setting is sent. Anthropic's internal set of 79 scripted agent tasks ran that way: neither model was given a thinking setting or an output limit, and Claude Haiku 5.5's effort was set to `medium`. Under those conditions, Claude Haiku 5.5 used thinking in 59% of its requests. Claude Haiku 4.5 did so in 22% of its requests.